**Q: I set up a PrivateLink interface endpoint for Claude Platform on AWS. Now I change my SDK's base URL to `com.amazonaws.us-east-2.aws-external-anthropic`, right?**

No, leave the base URL alone. That string is the endpoint service name, which you use when creating the interface VPC endpoint. The hostname that requests go to is a different string, `aws-external-anthropic.{region}.api.aws`, and it serves as the service's private DNS name. When private DNS is enabled on the interface endpoint, that hostname resolves to the endpoint from inside your VPC. As a result, both the SDK client and cURL requests continue with the base URL that they already had. The setting to verify is private DNS on the endpoint.